**Context7: current library documentation for an LLM's context**

Context7 is a plugin in the Claude marketplace that provides Upstash's Context7 MCP server. MCP stands for Model Context Protocol, and LLM stands for large language model. The purpose of the server is up-to-date documentation lookup: it takes version-specific documentation and code examples directly from source repositories and places them in the LLM's context, the text that the model has in front of it while it answers.

The marketplace listing presents Context7 as a response to a common problem with LLMs. By its account, outdated training data leads to two kinds of error. One is hallucinated APIs, meaning interfaces that the model makes up. The other is deprecated code patterns. The listing says that Context7 solves this by pulling current documentation straight from source repositories, so that the work does not rest on stale information.

Two main tools come with the plugin, and each has its own job. The tool `resolve-library-id` handles naming: it matches the name of a library to a Context7-compatible identifier. The tool `query-docs` handles retrieval: it fetches documentation for specific libraries. One tool therefore answers the question of which identifier corresponds to a library name, while the other brings back the documentation itself.

As for adoption, the Context7 listing in the Claude marketplace showed 417,801 installs.